A response in a Claude API eval that ends abruptly can look as though the model decided it was finished, when a limit actually cut it off. To catch the risk in advance, find the longest prompt in the case set and the longest answer that could plausibly be correct, then hold both up against `max_tokens` and the configured context window. Any response that still gets clipped should not be marked incorrect; its row should show `status: truncated`.